**Keeping a mod's drawing inside its own pane**

To draw in one particular pane and leave other panes alone, a Claude Code mod uses one string in two places. First, a command opens the pane under that `id`, as in `$.ui.open({ id: 'heat' })`. Second, the JavaScript hook registered for the `ui.render` event with `{ component: 'Pane' }` calls `next(e)` for any pane that is not `heat`. The field that it tests is `e.requestId`.

```javascript
on('ui.render', { component: 'Pane' }, async ($, e, next) => {
  if (e.requestId !== 'heat') return next(e)
  const { Text } = $.ui.resolve(e)
  return Text({ children: ['Shown only in the heat pane.'] })
})
```